**Reference card: what each thinking setting does to a Claude progress update**

Progress updates (beta) are notes that models such as Claude Opus 5.6, Claude Fable 5.2 and Claude Sonnet 5.5 write between tool calls, delivered as `thinking` blocks. The thinking `display` value controls what those blocks contain. The table covers two cases: an ordinary update, and the stand-in update that can close a response that stopped early with work unfinished.

| `display` | Ordinary update | Stand-in update |
|---|---|---|
| `"omitted"` | Empty | Empty |
| `"updates"` (needs the `thinking-display-updates-2026-08-18` beta) | Has text, and every `thinking` block with text is an update | The interruption sentence |
| `"summarized"` | Has text, but cannot be told apart from reasoning | The interruption sentence |
| `"titles"` | At most one thinking title | The interruption sentence plus a newline |

The interruption sentence is exactly `This part of the response was interrupted before it finished.` An equality check written for `"updates"` fails under `"titles"` because of the trailing newline.

On the models that write updates as `thinking` blocks, `"omitted"` is the default. A request that never sets `display` therefore gets update blocks with nothing to show.

Choosing `"summarized"` fills the blocks, but an application that wants to show updates while hiding reasoning has no marker to separate the two.

Claude Sonnet 5.5 offers an option that uses the thinking `type` instead: `type: "between_tools"`. With it, a `thinking` block that has text is always a progress update, no reasoning blocks are present, and no beta header is required.